**Does usage charged to customers eat into our usage tier's monthly cap?**

It doesn't count toward the cap, but the cap can still block it. Linked billing is the beta Claude Platform OAuth feature for billing Claude API requests to a customer's own organization, and those requests run in your organization.

- Usage you bill to a customer adds nothing toward your usage tier's monthly spend cap.
- Once your organization reaches that cap, the Claude API refuses all its requests with `enforced_spend_limit_reached`, including ones that bill a customer.

If you pay for some traffic yourself, watch that spend, because reaching the cap cuts off your paying customers too.